The idle status of a self-hosted Claude Managed Agents session is the signal to wait for before sending a message from code whose read loop quits at the end of a turn. Such a loop reacts to whichever turn ends first. When an earlier turn is still in progress, its ending can stop the loop before the reply to your new message comes in. Both the server's console and `ant beta:sessions connect` display the status.